**Does this Claude model allow tools to change between turns?**

An application running on Claude Sonnet 5 cannot use the beta that adds or removes tools partway through a conversation, while Claude Sonnet 5.5 and Claude Sonnet 5.6 can. So can Claude Haiku 5.5; Claude Opus 4.8, 5, 5.5 and 5.6; Claude Fable 5, 5.1 and 5.2; and Claude Mythos 5, 5.1 and 5.2. The Claude API feature that this list applies to is mid-conversation tool changes.